**Q: I attached a single document to a conversation in Claude Desktop (Claude for Government) and kept editing the original. Is Claude looking at a frozen snapshot or my live file?**

It depends on the filesystem. A file you attach individually is either copied or hard-linked into an uploads directory that belongs to that one conversation, and it is mounted read-only in the sandbox, the local virtual machine where Claude runs code. Where the filesystem uses a hard link, edits you make to the original while the conversation is open can be visible to the conversation, so don't assume a frozen snapshot. This differs from a folder attached to a Cowork session, where Claude's changes are written directly to the folder on disk.